Half of the digest that a warehouse-scheduling team receives describes papers that rerun a familiar idea on a fresh test set. Meanwhile a post from engineers who deployed the technique and watched it fail got one line. The developer tuning the prompt needs wording that flips those priorities.

The Field monitor quickstart for Claude Managed Agents ends its agent instructions with such a filter, stated as a rule plus one example on each side:

```markdown
Be ruthless about signal. A paper that restates a known result with a new benchmark is noise. A blog post that says "we shipped this in prod and here's what broke" is signal.
```

Under this rule, a known result with a new benchmark counts as noise, and a production report of what broke counts as signal. The text sits in the Markdown body of `agent.md`, after the five numbered steps.